**I heard that if I switch claude.ai accounts on my laptop, a Claude Code Remote Control session just keeps going and then dies with a 404 much later. Is that still true?**

No, that changed in Claude Code 2.1.234. Before it, you could get a misleading HTTP 404 hours afterward. From that release on, signing the computer in to a different claude.ai account or organization stops the running Remote Control session within seconds and tells you why.

Version 2.1.234 also improved effort handling in Remote Control. An effort level picked on a phone or on claude.ai/code applies to sessions hosted in the terminal, Claude Code Desktop or VS Code, and the session publishes its effort level to the connected clients.